A public library's catalogue team has a Go program that merges duplicate book records. The developer wants Claude to handle the messy cases as a long-running assistant, and she has begun writing HTTP requests and JSON structs by hand.

That work is unnecessary, because the Anthropic Go SDK already covers Claude Managed Agents, with calls such as `client.Beta.Agents.New` and `client.Beta.Sessions.New`. One command adds it to her module:

```bash
go get github.com/anthropics/anthropic-sdk-go/v2
```

Two import paths matter afterwards. The main path provides the package named `anthropic`, and the `option` subpackage holds client options such as `option.WithAPIKey`.

```go
import (
    "context"

    "github.com/anthropics/anthropic-sdk-go/v2"
    "github.com/anthropics/anthropic-sdk-go/v2/option"
)
```

Both paths carry the `/v2` segment, exactly as the install command does.